`gke.dns` tells the `cma-sandboxes` Helm chart, which runs Claude Managed Agents sandboxes on Kubernetes, how a GKE cluster serves DNS. It takes `kubeDns`, the default; `cloudDns`, for Cloud DNS for GKE, which Autopilot clusters use; or `nodeLocalCache`, for a kube-dns cluster with NodeLocal DNSCache, which also requires `gke.kubeDnsUpstreamIP`. A Standard cluster has that cache when this command prints `True`:

```sh
gcloud container clusters describe CLUSTER --format 'value(addonsConfig.dnsCacheConfig.enabled)'
```